**Postmortem: catalogue descriptions missing after a "finished" batch**

*Summary.* Our Python job sends product records to Claude through the Message Batches API and publishes the descriptions that come back. One run published fewer descriptions than it had submitted, and nobody noticed for three weeks.

*Cause.* The job waited correctly, using the Anthropic Python SDK:

```python
while True:
    batch = client.messages.batches.retrieve(message_batch.id)
    if batch.processing_status == "ended":
        break
    print(f"Still processing: {batch.request_counts.processing}")
    time.sleep(60)
```

Each pass logged the number of requests still in progress and slept 60 seconds. After the loop, though, the job reported success without looking further. A `processing_status` of `"ended"` does not promise that every request worked, because each result has its own outcome type.

*Recovery.* Batch results stay available for 29 days, and that clock starts when the batch is created. At 21 days old, the batch could still be read, so we could see which requests had failed and why.

*Changes made.*

1. The job now logs `batch.request_counts.succeeded` and `batch.request_counts.errored` after the loop.
2. Results of type `"expired"` are resubmitted.
3. For `"errored"` results, the job reads the `type` field of the error object, which is nested at `result.result.error.error`. An `"invalid_request_error"` goes to an engineer, since the request has to be corrected before another attempt. Any other error type is a server error and is retried as it stands.
4. The catalogue is growing, so submissions are now split to keep each batch within the limit of 100,000 requests or 256 MB.